**Glossary: terms that govern access to the Claude advisor tool and its data**

**Advisor tool.** A Claude Platform feature, in beta, through which an executor model consults a higher-intelligence advisor model mid-generation. On the Messages API it is added to the request's `tools` with type `advisor_20260301`.

**Executor model.** The faster, lower-cost model that does the task and generates most of the tokens.

**Beta header.** A header that opens up an experimental feature or a new model capability before it becomes part of the standard API. Because the advisor tool is still in beta, a Messages API request gains access to it this way.

**`advisor-tool-2026-03-01`.** The advisor tool's beta header. It is the single header listed as required for the feature, and the Messages API is the single API it is listed for.

**Advisor output.** The guidance that the advisor model writes. It is returned in the API response, and once the response is done, the advisor tool leaves nothing stored on the server side.

**Zero data retention (ZDR) status.** Eligible, with restrictions on Covered Models. The endpoint that this status covers is `/v1/messages` with the `advisor` tool.

**Covered Model.** A model, such as Claude Opus 5.6, that requires 30-day data retention unless the organization qualifies to use it with ZDR. The requirement follows the model into the advisor role, and a request from an organization or workspace that does not meet it fails. Claude Opus 5.5 is not a Covered Model and can advise the same executors as Claude Opus 5.6.

**HIPAA status.** Not eligible. A `/v1/messages` request with the `advisor` tool therefore carries two different data-handling labels: eligible for ZDR within the Covered Model limits, and not eligible for HIPAA.